Placed in the `tools` list of a new agent, the entry `{"type": "agent_toolset_20260401"}` includes the built-in toolset of Claude Managed Agents, a beta feature. Every tool in the set starts enabled, so nothing else has to be written to get `bash`, `read`, `write`, `edit`, `glob`, `grep`, `web_fetch` and `web_search`.

```json
{ "type": "agent_toolset_20260401" }
```

One platform differs: Amazon Bedrock does not offer the web fetch and web search tools.